# Worked example: announcing a started meeting in Zoom Team Chat

The "AI-Powered Team Chat Bot with LLM Integration" use case in the Zoom plugin (anthropics/knowledge-work-plugins on GitHub) has an advanced multi-skill example. The app subscribes to Zoom meeting events through webhooks, which are HTTP requests sent to the app when an event occurs, and notifies users in Team Chat.

```javascript
// Webhook handler for meeting events
app.post('/meeting-webhook', (req, res) => {
  const { event, payload } = req.body;
  
  if (event === 'meeting.started') {
    // Notify in Team Chat
    await sendChatbotMessage(channelJid, accountId, {
      body: [
        { type: 'message', text: `Meeting "${payload.object.topic}" has started!` },
        {
          type: 'actions',
          items: [
            { text: 'Join Now', value: `join_${payload.object.id}`, style: 'Primary' }
          ]
        }
      ]
    });
  }
  
  res.status(200).send();
});
```

Trace a request whose `event` is `meeting.started`. The handler takes `event` and `payload` out of `req.body`, the condition matches, and `sendChatbotMessage` posts a body with two elements. The `message` element names the meeting from `payload.object.topic`. The `actions` element holds one `Primary` button, "Join Now", whose value is `join_` followed by `payload.object.id`. The handler then replies with status 200. Any other event skips the message and still receives that 200.

Two items on the use case's testing checklist are relevant to code like this: buttons must trigger the appropriate actions, and failed API calls need error handling. The other five items check that the bot answers natural language queries, creates meetings from chat commands, sends meeting details back to Team Chat, parses LLM intent correctly and supports multi-turn conversation.